**Case study: which Claude API keys are affected when a workspace is archived?**

A company finished a pilot project on Claude Platform and planned to archive its workspace, named Pilot. Before doing so, the team inventoried its Developer API keys, the secrets that its code sends when calling Claude. Such keys come in three types (personal, service account and legacy workspace), and the type governs a key's identity, where it is valid and what ends it.

| Key | Acts as | Ends when |
| --- | --- | --- |
| Ana's personal key, scoped to Pilot | Ana, with her roles | Ana leaves or is removed from the organization, she loses access to Pilot, or Pilot is archived |
| Ingestion service account key, scoped to the organization | The service account | The service account is archived |
| Dashboard workspace key, created in Pilot | No one | Pilot is archived |

Two of the three keys were about to stop. Ana's key was tied to Pilot by its scope. The same rule covers service account keys: had the ingestion key been scoped to Pilot alone, archiving the workspace or losing access to it would have ended that key as well.

The dashboard key took longer to trace. Someone had chosen **Not linked** for **Linked account** when creating it, and that choice produces a workspace key. A workspace key is legacy and functions only in the workspace where it was created, so it could not follow the dashboard to its new workspace.

For the rebuilt dashboard, the team created a key linked to a service account. New integrations should use a key linked to a person or a service account, because an identity-bound key does not outlive whoever owns it.